**Reading a saved workflow: which call does what**

Open a file in `.claude/workflows/` and you will find two parts: a `meta` block, then a body of plain JavaScript that can use `await` at the top level. This is a saved Claude Code dynamic workflow, a script that coordinates subagents. When it needs a single subagent, the body calls `agent()`. To give every item in a list its own subagent, it uses `pipeline()`. For launching several agent tasks simultaneously and waiting until every one finishes, the function is `parallel()`.